**Q: How does anyone actually check that an MCP SDK follows the spec? Do the maintainers just say so?**

It's measured with tests. Conformance of Model Context Protocol (MCP) SDKs is determined by the conformance test suite, which lives at github.com/modelcontextprotocol/conformance. Every official MCP SDK runs that suite against its default branch and publishes the results. The pass rates feed into the SDK tier system: Tier 1 requires 100%, Tier 2 requires 80%, and Tier 3 has no minimum, with the rates calculated against applicable required tests only.